**Q: The Cobrowse tab shows me four keys. I assume the API Key and API Secret are optional if I'm not calling Zoom's REST API?**

Correct. The Zoom Cobrowse SDK gives you four credentials, copied from Zoom Marketplace (marketplace.zoom.us) under your Video SDK App's Cobrowse tab: SDK Key, SDK Secret, API Key and API Secret. The zoom-cobrowse-sdk skill, part of the partner-built Zoom plugin in `anthropics/knowledge-work-plugins`, marks the API Key and API Secret as optional and says they are used for REST API calls. If you do use them, note that both are private and belong on the server side only. Neither the API Key nor the API Secret is safe to expose in client code.